A developer of a customer-review dashboard reads the logs and sees that the code formatting Claude's replies runs on threads the application never created. That code is attached to an asynchronous request:

```java
client.async().messages().create(params)
    .thenApply(message -> format(message));
```

The `format` method is the dashboard's own, and `params` holds the request. The unfamiliar threads belong to the completion executor, which every client in the Anthropic Java SDK has. It does three jobs: starting async requests, processing their responses, and running callbacks already chained onto a call's future, through methods such as `thenApply`, when that call completes.

The dashboard's callback therefore shares an executor with the client's own request and response work. If the callback ever blocks, for instance on a database query, the `completionExecutor` builder method in the latest SDK version lets the developer supply a different executor.